**Q: I'm fairly new to this. I want to see what groups exist in Confluence, who's in one, and also find a colleague when I only know her first name. Is that possible over REST?**

All three are available in the Confluence Cloud v1 REST API, as listed by the confluence-api skill in Anthropic's claude-tag-plugins repository.

```
GET /rest/api/group
GET /rest/api/group/{groupId}/membersByGroupId
GET /rest/api/search/user
```

The first lists groups. The second lists the members of one group, with its ID in place of `{groupId}`. The third searches users and takes a `cql` parameter, CQL being the query syntax that Confluence search uses. A query of `user.fullname ~ "jane"` matches on the full name, where `~` is the contains or fuzzy operator.